A veterinary clinic's appointment-reminder project keeps a cheat sheet of terminal commands taped beside a monitor, and nobody is sure it is complete. The developer who inherited it wants to see what `ant`, the Claude Platform command-line tool, offers, straight from the shell.

The CLI describes itself in two steps. Running `ant --help` prints the local list of resources. Appending `--help` to a subcommand then shows the flags and parameters that the subcommand accepts:

```bash
ant --help
ant messages create --help
ant beta:agents create --help
```

Commands follow a `resource action` pattern, so the first listing supplies the resource name and the second fills in the options. Resources in beta, including agents, sessions, deployments, and environments, appear under the `beta:` prefix. The taped sheet can be checked against this output line by line.